Passing a Claude reply to a function that expects a plain dictionary calls for a conversion, because the Anthropic Python SDK returns the reply as a Pydantic model. The same holds when the destination expects JSON text. The model has a helper for each target: `to_dict()` for the dictionary and `to_json()` for the JSON string.

```python
from anthropic import Anthropic

client = Anthropic()

message = client.messages.create(
    max_tokens=1024,
    messages=[{"role": "user", "content": "List two prime numbers."}],
    model="claude-opus-5-6",
)

print(message.to_dict())
print(message.to_json())
```